**Q: I can create keys in our vault, so I figured I had everything I need on the Azure side for Claude's bring-your-own-key feature. Am I missing something?**

Creating keys is only one of three Azure permissions that customer-managed encryption keys (CMEK) with Azure Key Vault require. You must also be able to assign RBAC roles on the vault, since a role assignment is how Anthropic gets access to the key.

The third permission is in your Entra tenant: you need to be able to create service principals there, because Anthropic's application is added as one. Application Administrator or Cloud Application Administrator covers this, and so does an equivalent custom role.